**Q: How does the Claude Cookbook zoom tool work out what size an oversized image ends up at?**

The zoom tool recipe (Python, published November 22, 2025) uses `resized_size()`. An image must respect two limits, a maximum edge length and a maximum number of visual tokens (one per 28×28-pixel patch). The defaults are 2576 pixels and 4784 tokens for high-resolution-tier models such as claude-fable-5 and claude-sonnet-5; standard-tier models use 1568 for both. An image already within the limits is returned at its own size. Otherwise the function binary-searches along the long edge for the largest aspect-preserving size for which its inner `fits()` check of both limits passes:

```python
aspect_ratio = width / height
lo, hi = 1, width  # lo always fits; hi never fits
while lo + 1 < hi:
    mid = (lo + hi) // 2
    if fits(mid, max(round(mid / aspect_ratio), 1)):
        lo = mid
    else:
        hi = mid
return (lo, max(round(lo / aspect_ratio), 1))
```